Accenture, Deloitte, KPMG and PwC are among the consulting partners that can deploy Anthropic's zero-data-retention misuse detection for a business. A team that wants setup steps can turn to the developer docs, and one that wants to understand the architecture can read the security whitepaper. As for joining, Anthropic said it would send instructions to eligible customers for the public beta of Enterprise Frontier Safeguards.